Keeping a running tally that gets incremented after each eval round is not how a budget is tracked when hill-climbing a Claude app. The amount is derived from the files on disk instead. First, add up `cost_usd` across the per-case results of all rounds, found in each `vN/results.jsonl`. Second, include the billed `usage` logged for attempts that failed, which sits in every variant's `errors.jsonl` sidecar, since a failure does not cancel the charge. The two parts together are the cumulative spend of the `/claude-api hillclimb` run.